**When spend cap changes take effect**

Spend cap changes in Claude for Government take effect immediately. A spend cap is the limit a tenant administrator places on an organization's spending from its billing account in a 5-hour or 7-day window. Raising or clearing a cap admits the organization's next request. Lowering a cap below the organization's usage in the current window refuses its next request until the window resets.